**Q: Every Sunday night I flip between my calendar and my inbox trying to figure out what the week looks like. Is this something Claude can actually take over?**

Yes. Once your calendar and mail are connected to Claude, it can read both at the same time and plan the coming week from them. Reading them together lets it spot links that are easy to miss while you switch between tools, such as an unanswered email that a midweek meeting depends on. The result is a structured overview showing what needs your attention and when you actually have time to deal with it. For Outlook, the Microsoft 365 connector supplies both the calendar and the email.